**When a Claude Code setup outgrows one project**

Suppose a developer keeps a few skills and a hook in one project, or in a home directory for personal use. Claude Code runs these standalone, as it does agents and MCP servers, and nothing has to be packaged while only that project or that person relies on them. The answer changes once other people should get the setup, several projects should install it, or releases should carry versions. At that point the developer should make a plugin.